A network architect at a shipping company is updating the diagram that shows how traffic moves between staff laptops and outside services. The company runs Claude Desktop on third-party inference, with Claude reading Outlook and Teams through an Anthropic-hosted service, and he needs to draw the arrows correctly.

That service is the remote Microsoft 365 connector. Claude Desktop on the user's device calls a connector service in Anthropic's infrastructure, and that service calls Microsoft 365. Data in transit therefore passes through Anthropic's infrastructure, which is based in the United States. Anthropic does not collect or store any data that transits through the server.

His diagram needs one more arrow. Whatever Claude reads from Microsoft 365 becomes part of the conversation, and the conversation goes to the company's inference provider.